# Two records of MCP changes in the Compliance API activity feed

The Compliance API of Claude Platform lists an organization's activities at `GET /v1/compliance/activities`. Each item in the response's `data` array has a `type`. Two of those types describe changes to an MCP (Model Context Protocol) server, at different levels of detail.

## The server: `mcp_server_updated`

When an MCP server's configuration is updated, the feed records an `mcp_server_updated` activity, whose schema is named McpServerUpdated. Its required fields are `actor`, `mcp_server_id` and `mcp_server_name`. The optional ones are `id`, `created_at`, `organization_id`, `organization_uuid` and `attestations`, an array of objects.

## The tool: `mcp_tool_policy_updated`

Setting or clearing the permission restriction for an MCP tool produces an `mcp_tool_policy_updated` activity (schema McpToolPolicyUpdated). It names the `actor` and the server in the same way, through `mcp_server_id` and `mcp_server_name`, and adds a required `tool_name`. Among its optional fields are `max_permission`, `action` and `attestations`.

The `tool_name` field has two readings. It holds either the name of a single tool or the character `*`, which stands for the default that covers the whole MCP server. A reader who sees an asterisk is looking at a change to the server-wide default, even though the activity type mentions a tool.

On this activity, `attestations` lists the legal attestations that were given with the change, for example "safe_for_phi". The array is empty when the request carried none. A server that already carries an attestation is not asked for it again, so an empty array describes only that one request. It does not show that the server lacks an attestation.

Both types can be requested together:

```
GET /v1/compliance/activities?activity_types[]=mcp_server_updated&activity_types[]=mcp_tool_policy_updated
```